**Q: We're on the HIPAA-ready configuration. Can we bring our standalone Claude Design projects into Claude, and does our BAA cover them afterward?**

You can move them, but the coverage doesn't extend to them. Organizations with the HIPAA-ready configuration can move projects from standalone Claude Design (claude.ai/design) once an owner turns on both Artifacts and Design.

Projects and design systems that move are not covered under your Business Associate Agreement (BAA), so keep protected health information (PHI) out of them. One more rule applies to this configuration: design systems move only when an Owner or the Primary Owner uses "Move everything," the option that moves the whole organization's projects, templates, and design systems.